A public library wants short blurbs for its new-arrivals shelf, and its developer builds the feature in a low-code automation tool that offers only a generic "send HTTP request" step. A colleague's earlier script used Anthropic's client SDK and never mentioned a version, so the developer wonders whether one is needed at all.

It is. Claude API requests must carry the `anthropic-version` request header, which selects the version of the API. The colleague never typed it because the client SDK sets the header on the caller's behalf. A generic HTTP step has no SDK behind it, so the developer adds the header to the step's header list by hand:

```
anthropic-version: 2026-10-21
```

If the library later rebuilds the feature on the client SDK, that manual entry is no longer needed.